More products are meant to follow Kepler Finance, the Claude-powered research platform for financial analysts. That intention comes from the remark "Kepler Finance is our first product. It won't be the last," published by Anthropic on April 30, 2026, after a description of the platform as domain-agnostic by design. The speaker was Kepler's CEO and co-founder, Vinoo Ganesh.